**Do I have to write the tool-calling loop myself with the Claude API?**

*I'm new to this. Claude asked to call my function, and now I'm wondering how much plumbing is on me.*

For client tools, meaning tools that your application executes, something on your side has to run each tool named in a `tool_use` block and return a `tool_result` block for it, errors included. You have two ways to get there. The SDK's tool runner executes the tools and sends their results back to Claude for you, and it is the option to reach for unless you have a reason to do otherwise. Hand-written handling is the right fit when you need custom control over how tools are executed.